**`claude daemon stop` gave me `could not be verified as the daemon, so it was not signalled`. Should I just kill that PID?**

Not before you know what it is. On any platform, this message means the old process wasn't stopped. Find out which program has that process ID. If it's your own Claude Code supervisor, the background service that runs the sessions in agent view (research preview), stop it. Any other program should be left alone. After that, delete `~/.claude/daemon.lock` and start a new supervisor from your shell:

```bash
claude agents
```